**Study notes: banks, resilience and release speed**

Notes on Anthropic's Code Modernization Playbook, relating its view of banking to two of its general recommendations.

**The banking problem**
- The playbook says many banks depend on massive codebases that handle trillions in transactions each day.
- Those systems struggle to deliver the real-time processing that customers have come to expect.
- As a result, a bank can be limited in offering instant payments, real-time fraud detection and personalized services. Digital-native competitors provide these as standard.

**Resilience in modern architectures**
- Potential failures are isolated, so trouble in one service no longer cascades through the entire system.
- Circuit breakers, retry logic and graceful degradation are the patterns named for maintaining availability while individual components fail.
- The playbook's term for the outcome is "antifragile": a system that grows stronger through controlled failure and continuous improvement. Its opposite is a brittle system that requires complete downtime for updates.

**Development practice evolution**
- This is the playbook's name for replacing waterfall methodologies with CI/CD, meaning continuous integration and continuous deployment pipelines.
- Automated testing in those pipelines catches issues before they reach production.
- The tests validate functionality, and also performance, security and compliance requirements.
- Deployment frequency rises from monthly or quarterly releases to multiple deployments per day, which the playbook says lets organizations respond rapidly to market changes and customer feedback.